**Recognizing where a streamed Claude response starts and ends**

A client reading a streamed response from Claude can tell its position from the event type. The last event is `message_stop`, and `message_delta` events precede it. Earlier still are the content blocks, each marked by start, delta and stop events, while `message_start` opens everything. Code that reads the events should allow for `ping` events, which may be scattered across the stream. This is the event flow of Messages API streaming, according to a reference answer in the evaluation set of the Claude Cookbook's RAG (retrieval augmented generation) guide, published July 2, 2024.